**`api_key.created` and `api_key.revoked` in the Claude for Government Compliance API**

The `api_key.created` and `api_key.revoked` activities of the Compliance API gained fields in Claude for Government release 2026.11.10.2. On `api_key.created`, `scopes` says what the key can read. On `api_key.revoked`, the fields `api_key_id`, `name`, and `partial_key_hint` say which key it was. For a key that Anthropic revokes, `reason` is `anthropic_revoke`, and `detail` says why.